**Rules of thumb for sizing text before sending it to Claude Haiku 5.5**

Two thresholds matter when preparing a long prompt: the 1M token context window, which decides whether the text fits, and the 100,000-token mark, which decides the price tier.

**Rule 1: convert with the current ratio.** The current tokenizer arrived with Claude Opus 4.7. On it, 1M tokens corresponds to roughly 555k words or 2.5M Unicode characters. The older figure of about 750k words per 1M tokens describes models that came before this tokenizer. A 650k-word archive would come in under 1M tokens by the old ratio, but it exceeds the window of Claude Haiku 5.5.

**Rule 2: scale up counts taken on Claude Haiku 4.5.** Claude Haiku 5.5 tokenizes like Claude 4.7 and later models, so a text measured on Claude Haiku 4.5 grows by approximately 30 percent. A 40,000-token file becomes about 52,000 tokens, and an 80,000-token file becomes about 104,000.

**Rule 3: know which side of 100,000 tokens the prompt lands on.** The advertised "from $0.10 / $0.50" per million input and output tokens holds only for prompts up to 100,000 tokens. Above that length, input, output, cache write and cache read prices are all multiplied by five. By the ratio in Rule 1, the boundary sits near 55,500 words or 250,000 characters.

| Text | Approximate tokens | Fits in 1M? | Price tier |
| :-- | :-- | :-- | :-- |
| 30k words | 54,000 | Yes | Up to 100,000 |
| 200k words | 360,000 | Yes | Over 100,000 |
| 650k words | 1,170,000 | No | Not applicable |

These conversions are approximate, so a text close to either threshold needs a margin.